**Q: I validate MCP webhook callback URLs when the client subscribes. Is that enough to stop someone pointing my server at internal hosts?**

No. SEP-3415, the Model Context Protocol (MCP) Events Extension (created 2026-10-05, status Final), places the check at delivery time to defend against server-side request forgery (SSRF) and DNS rebinding, where the server is coerced into requesting internal hosts. In webhook mode the server:

1. validates the IP at delivery time against the IANA special-purpose registries
2. connects to that validated IP, using the original Host and SNI
3. follows no redirects

You can add an allowlist of callback URLs on top of these steps, but the allowlist is optional.